**Has an advisor model ever made a big difference on real coding work? I'm skeptical.**

It did on DeepSWE, Datacurve's benchmark of 113 original, long-horizon engineering tasks across five languages, checked by program-based verifiers. In Anthropic's runs, a low-effort Claude Sonnet 5 executor (the model doing the work) paired with an advisor (a second model it consults) scored 23 points higher than the same executor alone.

One condition matters when you read that number. These pairings used a client-side advisor loop, not the Claude Platform's advisor tool, although the accounting was identical, with advisor tokens metered per request. Each pairing had two runs, on August 7, 2026. The executor was Claude Sonnet 5, not Claude Sonnet 5.5.